Ten minutes before a sales demo, the founder of a wedding-planner assistant makes a last settings tweak in the Claude Console. He intends to have the prospect connect its Claude account the second he clicks **Save**.

He should leave a gap. With Linked billing, the Claude Platform beta in which customers pay for Claude usage through their own Claude organization, a change saved to the OAuth app can take a few minutes to reach `auth.claude.com`, Anthropic's authorization server. Wait a few minutes after the last change before linking a customer.

Scope changes show what happens otherwise. A pushed authorization request sent in the few minutes after the app's scopes change, before the change arrives, is refused with `invalid_scope`; the fix is to wait and send it again. The founder saves now, opens with his slides, and does the linking afterward.